PwC's coach plugin for Claude Code, which guides trainees through the firm's training session, is wired into a project distribution. That distribution contains a `CLAUDE.md` file that points to a coaching workflow for Claude. According to PwC partner Ussama Baggili, the plugin is triggered upon session start and is visible to the user upon first interaction.